**The values `2026-10-21` and `managed-agents-2026-04-01` on Amazon Bedrock**

An example request that lists the versions of a Managed Agents (beta) agent through the Claude API on Amazon Bedrock sends two dated header values:

```
anthropic-version: 2026-10-21
anthropic-beta: managed-agents-2026-04-01
```

The plain date `2026-10-21` goes in the string header `anthropic-version`. The value `managed-agents-2026-04-01` goes in `anthropic-beta`, which accepts an array of AnthropicBeta values. The List Agent Versions endpoint marks both headers as optional.